A property-management startup is scripting the token swap for the tunnel that connects its maintenance-request MCP server to Claude. The author needs to know which environment variables are always needed and which depend on the install.

With programmatic access, a Docker Compose deployment of MCP tunnels on Claude Platform (research preview) rotates the token by re-running the setup component, which authenticates through Workload Identity Federation. Three variables are exported every time:

```bash
export ANTHROPIC_FEDERATION_RULE_ID=fdrl_...
export ANTHROPIC_ORGANIZATION_ID=00000000-0000-0000-0000-000000000000
export ANTHROPIC_IDENTITY_TOKEN=...
```

Two more are conditional:

```bash
# export TUNNEL_ID=tnl_...
# export ANTHROPIC_WORKSPACE_ID=wrkspc_...
```

`TUNNEL_ID` is set only when it was set during install. `ANTHROPIC_WORKSPACE_ID` is set when the federation rule is workspace-scoped. With these in place and `--token-version` incremented in `docker-compose.yaml`, the script runs `docker compose run --rm setup`.